**Cross App Access (XAA) and Enterprise Managed Auth**

Cross App Access, abbreviated XAA, is something a connector developer works with Okta to enable when the product has an app in the Okta Integration Network and supports Enterprise Managed Auth. That feature, on Claude Team and Enterprise plans, connects an organization's users to an MCP server without an OAuth consent screen for each user. If XAA isn't enabled for the app, customers have to create a custom Okta app for the product.